**Watch limits in Claude Code: blocked merge, approve and force-push commands**

A watch is Claude's ongoing pull request work after `/ship`'s review or `/steward`. When Claude acts in a watch without a message from you, Claude Code blocks its direct `gh` and `git` commands that merge the pull request, approve it, turn on auto-merge or force-push.

**Warning:** the watch uses your code host sign-ins. It could still merge a pull request that your repository's branch rules let you merge without another person's approval. A setting in your session, such as a permission rule or a hook, can also let commands past the limits.